Credentials can disappear when a self-hosted Claude Managed Agents deployment goes back to a database backup. The ones at risk belong to workload authorization grants, so the warning concerns deployments that use those grants. For example, an operator rolling back an upgrade whose migrated database the old release refuses should check whether grants are in use. If they are, the operator reads the rollback rules for grants before beginning the restore.